**Q: I need savings on the Claude API that leave quality alone, but some of my traffic is latency-sensitive. What fits where?**

Three levers carry no quality cost and differ in timing. The Batch API takes 50% off, but results come back within 24 hours, so reserve it for work that can wait. A prompt audit, meaning a review of your prompts against the model you currently run, saved 14% on both model upgrades Anthropic tested. It improved quality on one of them and ran faster because it needed fewer tool rounds. Asking for shorter answers trimmed output tokens by 39%, which lowered cost by about 13% and sped up responses. For live traffic, the audit and shorter answers are the two that also improve latency.